**Meaning of "This part of the response was interrupted before it finished."**

The string `This part of the response was interrupted before it finished.` can appear in the final `thinking` block of a Claude API response from a model such as `claude-sonnet-5-6` that stopped early after a tool call or result. The thinking `display` values `"summarized"` and `"updates"` return it verbatim, `"titles"` adds a trailing newline, and `"omitted"` leaves the block without text. This block is a progress update (beta) that stands in for unfinished work.